Suppose a developer wants users to question a whole book, a research paper, a documentation set, or a podcast transcript through the Claude API. One approach is to place the full document, or several of them, directly in the prompt, along with any images. Response latency need not grow as a result when the material is reused as a stored prefix. The feature that makes this practical is prompt caching, which the Messages API enables through `cache_control`.